Debugging a production issue requires context about the error: stack traces, logs, spans, metrics, profiling data and trace connections. Supplying development teams with this material for every error is the job of Sentry, a platform for software monitoring whose daily intake runs to billions of events. The company behind it is described in Anthropic's Claude Managed Agents case study as a North American software business of medium size.